**Fixing a file encoding that Claude Code can't read correctly**

Claude Code can run into a file whose character encoding keeps it from being read the right way. Re-saving that file with UTF-8 as its encoding is the whole remedy. You can recognize this case by the wording Claude Code uses, which says that the file `can’t be read properly until it’s saved as UTF-8`.